Luca is adding a "browse servers" screen to his desktop assistant, a Model Context Protocol (MCP) host application. His first idea is to point the screen straight at the official MCP Registry, since that is where public server metadata gets published.

The official MCP Registry, currently in preview, is not intended to be consumed directly by host applications. A host application should consume other MCP registries, such as downstream marketplaces, through a REST API that conforms to the official MCP Registry's OpenAPI spec. So Luca writes his client code against that OpenAPI spec and connects it to a marketplace, or another MCP registry, that implements it. The spec exists to give host applications like his a standardized interface across those registries.